Readers of a Claude API cost report meet the starting assumptions first: scope, quality bar, baseline, platform, and the pages fetched along with their dates. The token profile comes next, then the ranked shortlist of levers, then the proposed changes. Skipped levers follow, and the next step or approvals needed finishes the document. This six-part order and the shortlist's required columns are all that the report skeleton of `/claude-api cost-optimize` fixes, and the remaining format is open.